**Four assumptions to drop before connecting workers to a self-hosted Claude Managed Agents server**

Workers are the processes that run a session's tools. Teams that bring their own often arrive with one of these beliefs.

*"Our hosted-service workers have to be rebuilt from nothing."* They don't. Workers that serve Anthropic's hosted Managed Agents service can serve your server instead. Hand the process that polls for work the three values that `cma-server-admin bootstrap` printed: `ANTHROPIC_BASE_URL`, `ANTHROPIC_ENVIRONMENT_ID`, and `ANTHROPIC_ENVIRONMENT_KEY`. Start it with `histchars`, `HISTFILE`, and `INPUTRC` set, apply the production-worker changes, and compare each session's image with the custom-image requirements. Workers triggered by webhooks are the exception, because your server sends no webhooks.

*"The address from my terminal works everywhere."* On the machine that runs the quickstart stack, `http://127.0.0.1:8400` reaches the server. Inside a per-session container it doesn't. Set that container's `ANTHROPIC_BASE_URL` to an address that the container can reach.

*"The SDK worker samples run unchanged."* The samples that run the SDK worker inside the sandbox read the environment key. On a self-hosted server, a session's container must not hold that key and uses the work item's secret, a credential valid for that one session. The samples therefore need edits before production use.

*"An image that works on one host is ready for Kubernetes."* Every custom image needs Git 2.38 or later, `curl`, `jq`, and ripgrep, but Kubernetes adds a package. The sandbox's startup checks call `nc`, and the version in your image must support `-z`, `-w`, and IPv6.